A `messages/count_tokens` result on the Claude API should be read as an estimate of input tokens, for two reasons. First, the number of input tokens actually used when the message is created can differ from it by a small amount in some cases. Second, the count might contain tokens that Anthropic adds automatically for system optimizations. The developer is not billed for those system-added tokens, since billing covers the developer's own content and nothing else.